`IZoomSDKRendererDelegate` is the interface that a class derives from to receive video frames in the Zoom plugin's raw video capture guide for the Windows Meeting SDK. The guide's subclass, `ZoomSDKRendererDelegate`, overrides three callbacks. `onRawDataFrameReceived` is called when a new video frame arrives, `onRawDataStatusChanged` when raw data status changes, and `onRendererBeDestroyed` before the renderer is destroyed.

```cpp
class ZoomSDKRendererDelegate : public IZoomSDKRendererDelegate {
public:
    void onRawDataFrameReceived(YUVRawDataI420* data) override;
    void onRawDataStatusChanged(RawDataStatus status) override;
    void onRendererBeDestroyed() override;
};
```